A finance director at a logistics company is reviewing next year's budget and sees a request to rebuild an aging order system. She knows what the old system costs to keep running and wonders whether that upkeep figure is the whole price of saying no.

Anthropic's Code Modernization Playbook argues that it is not. Its opening chapter, titled "Modernize – or get left behind," says the decision not to re-architect a software stack goes beyond the maintenance cost of technical debt. In the chapter's words, that decision "represents a fundamental threat to your company's competitive advantage." By the playbook's reasoning, the director would weigh the request against the company's competitive position as well as against the cost of maintaining the current system.